**Saving space in `tools` backfires**

To keep requests lean, the developer of a telescope scheduling assistant deletes entries from `tools` and plans to introduce each tool mid-conversation once it's needed. For the wait tool, which Messages API requests need when async tool results are running or arrive late, that plan fails.

A `tool_addition` block, which adds a tool partway through a conversation, can't define the wait tool. It can only point at an entry that `tools` already holds, by name:

```json
{
  "type": "tool_addition",
  "tool": { "type": "tool_reference", "name": "wait" }
}
```

With the entry deleted, that reference has nothing to name. Leave the wait tool's entry in `tools` for any conversation in which the assistant might have to add it back later, such as when a long exposure finishes and its result comes in.